To let Claude run code in its sandbox through the Claude API, a developer lists the code execution tool in the request's `tools`, and no beta opt-in has to accompany it. Whether the chosen type is `code_execution_20260521`, `code_execution_20260120` or `code_execution_20250825`, the request works without an `anthropic-beta` header. An existing integration may still be sending one of the legacy code execution beta headers, and those are still accepted as valid ways to opt in.